`DISABLE_GROWTHBOOK` is a Claude Code environment variable that turns off feature-flag fetching when set to `1`. It requires Claude Code v2.1.124 or later. The name still works, but it has been superseded by `CLAUDE_CODE_DISABLE_FEATURE_FLAGS`, which needs v2.1.319 or later. Prefer the newer name, and keep `DISABLE_GROWTHBOOK` only when a machine running v2.1.318 or earlier reads the configuration.

```bash
export DISABLE_GROWTHBOOK=1
claude
```